**Worked Example: Taking One Invention Through Four Patsnap IP Plugin Skills**

Suppose an engineering team has written an invention disclosure for a new valve design and has added the Patsnap IP Plugin to Claude. The team and the order of steps are illustrative; each skill's description is what the plugin's marketplace listing gives.

**Shaping the idea.** The team starts with ip-innovation-harvesting, the skill for turning real research and development problems, proposals or invention disclosures into patentable ideas. It is designed to keep the facts that the engineers supplied, compare them with prior art, and list both the differences and the experiments that remain to be run.

**Testing whether it is new.** With a sharper proposal in hand, the team turns to ip-novelty-search. This skill compares the valve's features with the closest patents and verifies the decisive evidence. Novelty and inventive step are reported separately.

**Researching freedom to operate.** Later the product is confirmed and the target countries are chosen, which are the inputs that ip-fto-search is written for. The skill screens candidate patents for freedom-to-operate (FTO) research, leaves it to the team to select which ones enter claim analysis, and builds claim charts.

**Checking a finished report.** The team also holds an earlier FTO report and wants its quality examined. The patent-search-report-reviewer skill suits this task, and it checks points such as search terms, queries, selected references and original evidence. It can equally review patent search, novelty and inventive-step, invalidity search and EoU reports, EoU being the abbreviation that the plugin uses for investigating third-party products that may use one's own patents.